**Q: I've always assumed that if a client's name comes up in a custodian's account-owner records, the client owns that account. Does Claude for Financial Advisors assume the same?**

It doesn't. The account-only systems rules in Anthropic's Claude for Financial Advisors plugin state that "A name on an account is not always an owner." Owner records in a system such as a custodian can list people who have authority over an account but don't own it. The rules give two examples: an agent under a power of attorney, and a view-only contact. A search by name finds these people too. A household member's name can therefore bring back an account on which that person is only an agent or a view-only contact, and which the household does not own.